`installation_settings.update`, reached through `client.organization.plugins` in the Python SDK, sets who can use an organization-owned plugin in the Claude Enterprise Plugins API. The target is its positional argument: a group's `rbac_group_` ID or `"organization"`. `plugin_id` and `installation_preference` are keywords. The method returns the setting and needs an Enterprise Admin API key with `write:plugins`.

```python
import anthropic

client = anthropic.Anthropic()

setting = client.organization.plugins.installation_settings.update(
    "rbac_group_01F3xQqQzXyWvUtSrQpOnMlK",
    plugin_id="plugin_01Hq3vX8kZcN2mB7pR4tY9wL",
    installation_preference="available",
)

print(f"installation_preference: {setting.installation_preference}")
```